Nobody can predict which websites a genealogy app's agent will need, since each family name leads to different parish pages and local archives. The developer's list of permitted sites is always one short.

In Claude Managed Agents, an environment with `limited` networking lets `web_search` and `web_fetch` reach only the hosts in `allowed_hosts`. When the sites can't be listed in advance, the other mode is `unrestricted`.

That mode reaches further than the two web tools. It gives the whole sandbox full egress, meaning outbound network access, so secrets and sensitive files must be kept out of that sandbox. Anyone setting this up for someone else should offer `unrestricted` with that warning and leave the choice to them. The agent, created in TypeScript with `client.beta.agents.create`, still needs both web tools set to `enabled: true`.